**What an AI knows about the person using it**

Conversations with an AI often carry material that a person would keep out of public view. Someone describes a medical worry and asks what it might mean. Someone else talks through a problem with money, or shares a draft of an email that they are nervous to send. None of these are things people would broadcast, and all of them involve handing over personal details in exchange for help.

That habit raises a practical question: once an AI has been given those details, what does it actually know? Claude Academy takes up this question in a tutorial titled "What does AI know about me?". The tutorial is a video that runs 5 minutes, and it opens from exactly the observation above, that people bring medical questions, money worries and anxious emails to AI.

The video approaches the question by tracing movement. It follows a piece of information that a person has shared and shows how it travels through the four places where it can end up. The question of what an AI knows thus becomes a question about location: where a shared detail goes after it is given. Viewers who want further background are pointed from the tutorial to "How AI works".